An analytics team keeps a searchable archive of SQL scripts for its Claude assistant, saved long ago as `voyage-code-4` vectors of the default 1024 dimensions. A move to a smaller server means shrinking them to 256, and re-sending every script to Voyage AI (the third-party provider, as Anthropic offers no embedding model) looks wasteful.

Re-embedding can be skipped. These are Matryoshka embeddings, which hold coarse-to-fine representations in one vector. Stored ones are shortened in two steps: keep the leading dimensions, then normalize again by dividing each row by its Euclidean norm. A row with a norm of zero should raise an error to prevent division by zero. In this Python code, `embd` is the list of stored vectors:

```python
import numpy as np


def embd_normalize(v: np.ndarray) -> np.ndarray:
    row_norms = np.linalg.norm(v, axis=1, keepdims=True)
    if np.any(row_norms == 0):
        raise ValueError("Cannot normalize rows with a norm of zero.")
    return v / row_norms


resized_embd = embd_normalize(np.array(embd)[:, :256]).tolist()
```